A tool runner from `thread.tool_runner` that resumes a turn on an Anthropic Ruby SDK message thread (beta) also runs the tool calls from earlier in that turn. Those calls are not in the message the runner yields, and they include calls that an earlier runner stopped at with `break`. To choose which calls run, finish the turn with `send_message` instead, then answer its calls in `thread.messages` yourself.

```ruby
thread.send_message # no messages: resumes the turn
thread.messages     # holds the tool calls to answer
```